A user who has just had a plugin settings file created is told two caveats: changes take effect after restarting Claude Code, and the file is gitignored, so it won't be committed. Claude also reports where the file was written, summarizes the current configuration, and explains how to edit the file by hand if that is needed. These instructions apply once the file has been written, and they make up the "Inform User" step of `create-settings-command.md`, the example command in the plugin-settings skill of Anthropic's plugin-dev toolkit.